**Q: My nightly job has to cover 12 Claude Enterprise organizations that share a parent. How many Security posture results requests is that?**

Twelve. The Compliance API's Security posture results endpoint reads a single organization per call, so a report that spans a parent organization means looping over its organizations and combining the responses yourself. Each response shows how that organization's security controls are rated at the time of the request, without history.

The job authenticates with a Compliance Access Key that holds either `read:compliance_org_data` or `read:org_audit`. Handle 404 per organization: the endpoint returns it for any organization whose Security posture page is turned off, even when the key belongs to the parent.